On a wedding-planning marketplace, a Ruby helper formats each Claude model for an admin table, and it first checks that its argument is an `Anthropic::ModelInfo`. The developer upgrades to the Ruby SDK for Claude API version `2026-10-21` and moves the listing call to the beta namespace so that it keeps sending a beta header. The check now rejects every model.

The namespace changes the return type as well as the call path. In the Claude SDKs for this API version, beta Models methods return `BetaModelInfo`, while non-beta ones return `ModelInfo`. Ruby's full names are `Anthropic::Beta::BetaModelInfo` and `Anthropic::ModelInfo`.

```ruby
page = client.beta.models.list(betas: [beta])
```

The helper should expect `Anthropic::Beta::BetaModelInfo` for models fetched this way. Calls that stay on `client.models`, without betas, still produce `Anthropic::ModelInfo`.